The prompt of a podcast research notebook changes shape from one call to the next. Sometimes it holds two interview transcripts, sometimes nine, with the host's notes appended in between. Each time the layout changes, the developer edits PHP code that works out which piece should carry the mark for reuse, and she is tired of maintaining it.

Prompt caching in the Anthropic PHP SDK has an automatic option. In addition to setting a `'cacheControl'` key on a chosen block, a developer can pass `cacheControl:` as a top-level argument of `$client->messages->create(...)`, beside `model:`, `maxTokens:` and `messages:`. It auto-places the cache marker on the last cacheable block of the request, so her selection code can be deleted.

To confirm that the cache is in use afterwards, she reads `$message->usage->cacheCreationInputTokens` and `$message->usage->cacheReadInputTokens` from the response.